**Deciding Whether Scribe MCP Fits a Team**

A team that is weighing Scribe MCP, the Claude marketplace listing that connects Claude to Scribe, can work through four checks in order.

**1. Is the team an eligible Scribe customer?** Scribe MCP is available to Scribe customers on Optimize, or on Capture (Enterprise Grid / Global). A team on one of these can continue to the next check. The listing names no other eligible customers.

**2. Is this the kind of information the team wants Claude to have?** According to the listing, the connection securely supplies Claude with a structured record of how a team's work actually gets done. The listing says that this record is built from real work rather than documentation, and it presents the record as the information that AI programs are missing. That description is the listing's own claim.

**3. Can the connecting user see the relevant material in Scribe?** Scribe MCP uses OAuth for authentication and respects the user's existing Scribe permissions. Claude sees only the teams, documents and workflows that are visible to that user. If a workflow is hidden from the user in Scribe, it is also hidden from Claude.

**4. Does the team want Claude to work with activity?** Three of the listed tools have activity in their names: `search_my_activity`, `read_activity_steps` and `create_scribe_from_activity`. A team can compare these names with the tasks that it has in mind.